Marta, a data engineer, joined a project where someone had written several warning rules by hand. She wonders how Claude will know which rules exist and whether each one is on or off when she asks to switch some of them.

The hookify plugin's configure command tells Claude to discover rules with the Glob tool, using this pattern:

```
pattern: ".claude/hookify.*.local.md"
```

Each matching file is a hookify rule: a markdown file with YAML frontmatter. Claude is told to read every file and extract two fields from the frontmatter, `name` and `enabled`, and from those to build a list of rules with their current state. A file such as `.claude/hookify.warn-rm.local.md` fits the pattern. The list is what Marta then chooses from when the command asks which rules to enable or disable.